**pandoc in the docx skill**

Pandoc is the tool that the docx skill in Anthropic's claude-agent-sdk-demos repository assigns to text extraction. When Claude only needs to read the text of a .docx file, the skill has it convert the document to markdown, noting that pandoc preserves document structure well and can show tracked changes:

```bash
pandoc --track-changes=all path-to-file.docx -o output.md
```

The `--track-changes` option accepts one of three values: `accept`, `reject` or `all`.